A blocked font and a blocked library affect artifacts in claude.ai and Claude Desktop differently. Without Google Fonts, an artifact renders in a fallback typeface, but nothing replaces a missing JavaScript library such as React or a charting package, so the parts depending on it fail. The hosts whose blocking causes this are `unpkg.com`, `code.jquery.com`, `cdn.plot.ly`, `cdn.jsdelivr.net`, `cdn.tailwindcss.com` and `cdnjs.cloudflare.com`.